**The quickstart agent that seems to have vanished**

A developer prototyping a plant-care chatbot finishes the quickstart for self-hosted Claude Managed Agents, and the agent replies correctly. He then signs in to the server's web page with his company account, which has the `developer` role, and finds no trace of that agent or its session.

Nothing was lost. The quickstart's agent and session were created with the server API key, and anything of that kind appears only to administrators in the console, the browser interface at the server's API address. People with the `developer` or `user` role see just the agents and sessions they created under their own sign-in.

He can ask an administrator, who sees everything on the server, to look at the quickstart's session. For an agent that shows up in his own list, he can create one in the console while signed in.